**Q: The `endpoint_url` I read from `anthropic_beta_telemetry_destinations` has no `/v1/traces` on the end. I assume Anthropic's API adds that itself?**

Your assumption holds, with one exception. In this data source of the Anthropic Terraform provider, an item's `endpoint_url` is the base URL of the destination's OTLP/HTTP endpoint, returned exactly as it was registered. When the API makes a delivery, it appends the path for the signal being sent, such as `/v1/traces`.

The exception is a destination that has `traces.endpoint_url` set. That attribute holds the full URL that the API posts traces to, so the path isn't appended in that case. When `traces.endpoint_url` is `null`, traces go to the base `endpoint_url` with `/v1/traces` added.